**Which Fastly Agent Toolkit skills does a task call for?**

Skills in the Fastly Agent Toolkit, Fastly's plugin for coding agents, are installed one by one according to the user's workflow. Once in place, they activate automatically based on context, so the decision comes at install time. Fastly describes the toolkit as covering the full Fastly development lifecycle, and the stages of that lifecycle are a way to sort the choice.

**If the work is writing and linting VCL,** the relevant skills are the ones for Falco and XVCL.

**If the work is running Compute applications locally,** look to the Viceroy and Fastlike skills. For developing Compute apps in Rust, Fastly gives the pairing of `falco` and `viceroy` as its example.

**If the work is managing services, caching, security and deployment via the Fastly CLI and API,** two skills match: Fastly CLI operations and Fastly platform knowledge. The platform knowledge skill covers seven topics:

- services
- caching
- WAF
- TLS
- DDoS
- purging
- API usage

Two of Fastly's suggested prompts belong to this management stage. "Configure a new Fastly service with caching and WAF rules" touches three of the listed topics, namely services, caching and WAF. "Help me set up logging endpoints and purge strategies for this Fastly service" brings in purging.